A manufacturer's staff use an in-house tool that answers questions about design documents. The company already has a legacy zero data retention (Legacy ZDR) arrangement with Anthropic. It wants a newer model, such as one from the Claude Fable line, without switching a workspace to 30-day storage.

Claude Fable 5.2, 5.1 and 5 are Covered Models, which require 30-day retention unless the organization qualifies to use them with zero data retention. An organization that already has Legacy ZDR can apply for a data retention exemption. The exemption is for using supported Covered Models under Legacy ZDR for internal use, which matches a staff tool. The company should confirm that the model it wants is a supported one.

The application covers the Claude API, Claude Platform on AWS, and Claude Models on Google Cloud (Anthropic managed).